**Troubleshooting: Concerns Before Starting Claude Academy's AI Fluency Course**

These entries address obstacles that a learner might expect when enrolling in "AI Fluency: Framework & Foundations" on Claude Academy.

**Concern: "I don't pay for an AI subscription."**
No payment is needed. The course activities can all be completed without a paid subscription. If you want to use Claude, a free account from claude.ai is enough.

**Concern: "I use a different chatbot, and the examples show Claude."**
Keep using the tool you prefer. Claude, Anthropic's AI assistant, is the system featured in the examples, but the course welcomes any language model or AI chatbot. The reason is that the principles and skills being taught apply across different AI systems.

**Concern: "I planned to watch the videos and leave it there."**
Watching alone misses the practice. Throughout the course, learners apply what they are learning by working directly with a language model, so access to one is necessary. The introductory lesson estimates 5 to 10 minutes for this setup exercise.

**Concern: "AI changes so fast that the material will go stale."**
The course was designed with that change in mind. It aims to build a lasting framework for working with AI systems, one that reaches past simple, temporary tips and tricks. The skills it develops are intended to remain relevant as the technology evolves.